Moving a legacy COBOL system to the cloud, building forecasts, and working through massive trading datasets are three real-world financial services tasks that Anthropic demonstrates live with Claude Code. These demonstrations are part of the on-demand Anthropic webinar titled "Claude Code in Financial Services: From Analyzing Data to Modernizing Legacy Systems."